**Conversation started on prompt v1, drifted to v3 through our deploys. Surely v1 is the "true" prefix to pin?**

Pin v3, assuming v3 is what the last successful request carried. The Claude API's prefix check asks whether the conversation before a replayed `thinking` block is unchanged from when the block was produced. The newest thinking in this conversation was produced after v3 of `system` was sent, so returning to v1 or v2 makes that thinking invalid. A rollback is simply another change.

The same holds for `tools`. For each running conversation, store the `system` and `tools` of its last successful request and keep sending those. Safety changes and required deletions of secrets, injected text or personal data still have to reach the conversation.